A tabletop-miniatures shop runs its stock alerts from a bare shell script, and the owner wants Claude to word the restock announcements. He has an API key in the `ANTHROPIC_API_KEY` environment variable and no wish to install anything more.

One `POST` request to the Messages API, the Claude API endpoint that takes a conversation and returns Claude's reply, does the job from cURL:

```bash
curl https://api.anthropic.com/v1/messages \
  -H "content-type: application/json" \
  -H "x-api-key: $ANTHROPIC_API_KEY" \
  -H "anthropic-version: 2026-10-21" \
  -d '{
    "model": "claude-opus-5-6",
    "max_tokens": 1000,
    "messages": [
      {"role": "user", "content": "Write a two-line restock notice for dragon miniatures."}
    ]
  }'
```

Three headers go out: `content-type` declares JSON, `x-api-key` carries the key, and `anthropic-version` is set to `2026-10-21`. The body has three fields: `model`, here `claude-opus-5-6`; `max_tokens`, here 1000; and `messages`, an array holding an object with `role` and `content`. The reply comes back as JSON containing the assistant's message.